**How to let installed plugins override deny rules under sec-default**

Where Claude Code's `sec-default` mod is seated, a plugin that a person installs cannot loosen a deny rule. An organization that wants its people's plugins to override deny rules, along with everything else sec-default holds with them, can say so as follows.

1. Add the option to managed settings, under the plugin's own options:

```json
{
  "pluginConfigs": {
    "cc-plugin-sec-default@builtin": {
      "options": { "allowModsToOverrideDenyRules": true }
    }
  }
}
```

2. Use the literal `true`. No other value counts.

3. Keep the key in the managed source. The mod reads it through `$.settings.read({ source: "policy" })` and nowhere else, so a copy in a person's, a project's or a local settings file, or passed in `--settings`, is never consulted. If the policy cannot be read, all the rules go on holding.

4. Check that an administrator composed the policy. The option is not taken when the only policy is a document the person can write themselves (the Windows `HKCU` hive), nor from a remote policy that the server has not yet confirmed this session. A policy of either sort still holds what it holds, but it grants nothing.

5. With several managed sources, set the option in `administratorPolicy` too. The mod holds whatever `administratorPolicy` holds, and it takes an option only where `administratorPolicy` says so as well.

One environment is an exception to these steps: a Cowork cloud session sets the option aside in the settings its organization serves.